# Decision guide: which path ci-review takes

The ci-review skill of the Claude Security plugin for Claude Code runs inside the plugin's GitHub Action and chooses its route from a probe file, `.git/claude-security-probe.json`. That file holds the job's settings, including the scan's effort tier in `effort` and the folder for reports in `reports`. The checks below apply in order.

**Is the probe file missing?** The skill stops with one line, saying that the command is for the plugin's GitHub Action and that `/claude-security` is the command for scanning where the user is.

**Is `branch_scan` `true`?** The skill follows the scan-codebase recipe over the entire repository, unscoped, and sets `focus` by that recipe's size gauge. After the recipe's redactor finishes, and only if a report was rendered, it writes the completion file `CLAUDE-SECURITY-COMPLETE`. It then reports what was scanned, the number of findings and the stamped verification status.

**Is `fixes_only` `true`?** No new scan runs, since the scan counts as done. The skill picks the report directory in `reports` that holds `CLAUDE-SECURITY-COMPLETE`, performs the suggest-patches step on it, and gives the final report. The scan, the re-check of earlier findings, the completion mark and the explanations are all skipped, even where the patch step would normally continue to the re-check.

**None of these?** The skill scans the pull request with the scan-changes recipe. When `pull_request.merge_base` is a sha, that sha is the base and is passed as `--base <merge_base>`; without one, the recipe's default base order decides. If the range turns out to contain no changed files, the skill says so in one line and stops. Otherwise every later step waits for the redactor.